**An upload request arrives with no file inside (Inference hooks)**

A Claude Enterprise organization's AI security server can be asked to judge an upload whose bytes are absent. Its own policy and the rest of the request have to decide, and `sensitivity_labels` is unaffected by the missing bytes. The cause is spelled out in `reason`: `not_supported` when the upload route sends no content, `not_enabled` when the organization left content off, `null` when neither fits.

```json
"content": {
  "type": "not_sent",
  "reason": "not_enabled"
}
```

In an Inference hooks file frame (file checks, beta), this state is `content.type` `not_sent`.